**Q: I run operations for a small team and I'm new to this. What sorts of jobs can I actually give Claude?**

Anthropic's Claude product overview lists both small and large jobs. Routine work includes updating metrics and consolidating feedback or data so that the items needing your opinion come to the surface. Audits are its example of a large project. Other common uses it names are writing first drafts and editing, creating briefs from meeting notes or account records, reconciling data from different sources into a spreadsheet or dashboard, and pulling information into slides and presentations. For programming, the overview directs users to Claude Code. If you are unsure where to begin, its suggestion is to ask Claude itself.